**Where Allow local MCP servers applies**

The **Allow local MCP servers** switch in the Enterprise Admin Console (**Desktop 3P > Connectors**) stops Claude Code 2.1.335 or later from starting local (stdio) MCP servers when it's off. Its reach extends past the interactive terminal. In sessions that use the developer's sign-in to the organization, Claude Code also follows the switch in VS Code, in `claude -p` scripts, and in Agent SDK apps.